**`data-state` and `data-if` with an html-plan `doc-machine`**

`data-state` attaches a screen to a state in `doc-machine`, the html-plan block that draws a lifecycle: each state's screen goes in a `<div data-state="…">`. The reader sees the diagram, one line about the current state and that state's screen. A tap on a state moves there and lights up the arrows out of it. The current state is published like an answer, so the `data-if` element below shows only in the `failed` state of the machine named `msg`.

```html
<div data-state="failed"><doc-mock …>…</doc-mock></div>

<div data-if="msg=failed">…</div>
```